Licensed legal judgment about a specific situation is something a tool can't supply, while research, organization and structure are things it can do well. That distinction is the stated reason one plugin handles non-lawyers differently, framing outputs as research and pausing before steps with legal consequences. The same explanation argues that a mistake usually costs more than a few well-timed hours with a lawyer. Both claims are made by the setup script in the `cold-start-interview` skill of ai-governance-legal, a plugin in Anthropic's claude-for-legal repository.